**Matching agent needs to Claude Agent SDK features**

An agent that must keep lasting instructions can use CLAUDE.md files, and one that addresses several audiences can use output styles. Planning a complex task without carrying it out is handled by plan mode. Custom slash commands shorten common operations, hooks automate compliance tracking and audit trails, and subagents supply domain expertise under coordination. Python scripts for complex computations run through the Bash tool. All seven Claude Agent SDK features appear together in one notebook from Anthropic's claude-cookbooks repository, the Chief of Staff Agent.